A regulatory affairs associate at a small device company has finished describing how her trial will measure benefit, and she now wonders where blood pressure checks and eligibility tests belong. She is working from the FDA clinical protocol template bundled with the clinical-trial-protocol skill in Anthropic's anthropics/healthcare GitHub repository. The template is a suggested format for Phase 2 and 3 trials run under an Investigational New Drug (IND) or Investigational Device Exemption (IDE) application.

Her answer is Section 8.2, "Safety and Other Assessments." There the writer lists and describes every study procedure and evaluation that monitors safety and supports understanding of the safety of the study intervention, meaning the drug, biologic or device under test. Procedures done for other purposes, such as screening, eligibility and enrollment, go there too. She enters both groups where the template shows `<Insert text>`.